`safeguards_storage` is a setting on a Workspace in Anthropic's API, and version 2.22.0 of Anthropic's `ant` CLI gave it a new value. The release, dated 2026-12-18, added `none`, which is the value for zero data retention. This was the one feature listed for 2.22.0 of the command-line tool.